Incorrect assumptions between two or more services create system-level vulnerabilities, and these are the target of the continuous AI-powered dynamic application security testing (DAST) that Anthropic was implementing in staging as of July 2026. The same staging environment hosts external pentests for major launches and periodic DAST scans for logic bugs that static scanning overlooks or cannot detect. The move toward continuous scanning reflects the idea that dynamic testing should keep pace with how often code is deployed, which Deputy CISO Jason Clinton names as the enduring principle of the Deploy (CD) stage.